Replacement, with the old tunnel kept working until then, is the migration path for a Claude Enterprise MCP tunnel installed from the research preview's Docker Compose file or from Helm chart 2 or an earlier chart. Start with the checks for upgrading from research preview. To confirm that a tunnel belongs in this group, ignore the **Beta** badge and look on its page in **Organization settings > Tunnels** for a banner that reads "This is a beta tunnel".